Raj, the sole developer at a small accounting software firm, launched an MCP server on Cloudflare Workers with no sign-in step. Now he wants people to authorize before they reach the tools, and he dreads writing token issuance and a consent screen himself.

The `build-mcp-server` skill in Anthropic's mcp-server-dev plugin points to a package that Cloudflare ships, `@cloudflare/workers-oauth-provider`. The skill describes it as a drop-in that handles the authorization server side of OAuth: the CIMD/DCR endpoints, token issuance and the consent UI. It wraps Raj's `McpAgent`, Cloudflare's wrapper class for MCP servers on Workers, and gates the `/mcp` path behind a token check.

Two resources show how to proceed. The Cloudflare template `cloudflare/ai/demos/remote-mcp-github-oauth` demonstrates the wiring, and the skill's `auth.md` reference file covers the protocol details.